# Reading connectors, connector requests and request blocks in the Anthropic Python SDK

The beta organization API in the Anthropic Python SDK has three top-level resources that deal with connectors. Each can fetch one record or list many, but they do not all take the same identifier.

The first is `client.beta.organization.connectors`, which has exactly two methods. `retrieve(connector_id, **params)` sends GET /v1/organizations/connectors/{connector_id} and gives back a `BetaConnector`. `list(**params)` sends GET /v1/organizations/connectors and gives back a `SyncPageCursor[BetaConnector]`, the paged result type for this list.

Nested under connectors is `rbac_roles`, where RBAC stands for role-based access control. To see the RBAC roles for one connector, call `client.beta.organization.connectors.rbac_roles.list(connector_id, **params)`. It reads GET /v1/organizations/connectors/{connector_id}/rbac_roles and returns a `SyncPageCursor[BetaConnectorRBACRole]`.

The second resource, `client.beta.organization.connector_requests`, uses a different argument name: `directory_connector_id`. A single request comes from `retrieve(directory_connector_id, **params)`, which calls GET /v1/organizations/connector_requests/{directory_connector_id} and returns a `BetaConnectorRequest`. The collection comes from `list(**params)`, which calls GET /v1/organizations/connector_requests and returns a `SyncPageCursor[BetaConnectorRequest]`.

The third, `client.beta.organization.connector_request_blocks`, is also addressed by `directory_connector_id`. Its `retrieve(directory_connector_id, **params)` method returns a `BetaConnectorRequestBlock` from GET /v1/organizations/connector_request_blocks/{directory_connector_id}, and `list(**params)` returns a `SyncPageCursor[BetaConnectorRequestBlock]` from GET /v1/organizations/connector_request_blocks.

With `client` as an SDK client and both IDs already in variables, the single-connector reads look like this:

```python
org = client.beta.organization

connector = org.connectors.retrieve(connector_id)
roles = org.connectors.rbac_roles.list(connector_id)

request = org.connector_requests.retrieve(directory_connector_id)
block = org.connector_request_blocks.retrieve(directory_connector_id)
```